**Where `/model`, `--model` and `ANTHROPIC_MODEL` apply**

`/model`, the Claude Code command that opens a menu for switching models, works in two places: Claude Desktop and the terminal. The other two model-selection methods are scoped differently. The `--model` flag, which chooses a model for one session at launch, applies to terminal sessions. The `ANTHROPIC_MODEL` environment variable, which sets a default model for future sessions, also applies to terminal sessions.